**Handling failures and traffic when scraping the MCP Registry**

A failed or rate-limited request to the MCP Registry REST API (in preview) calls for a retry with backoff, not a restart of concurrent full downloads. Incoming user requests should not each set off a complete crawl either; results are meant to be saved locally. The client making the calls should also be able to negotiate HTTP compression and decode it, which `curl --compressed` does. These practices apply to aggregators, the downstream consumers that add value on top of the registry.